# Design note: delivering Auto mode rules through Claude Code managed settings

Claude Desktop on 3P passes rules to its Auto mode safety classifier, which blocks risky actions, through the `autoModeRules` key. A `claude` command started in a terminal or in a session's shell never gets that key. To cover it, deploy Claude Code's `autoMode` settings in Claude Code managed settings on each device. A session that receives rules from both places combines the lists.

**Who reads what**

| Session | Device managed settings | `autoMode` in `~/.claude/settings.json` |
|---|---|---|
| Task | Read | Not read |
| Local Code session | Read, unless server-managed settings or a Claude apps gateway's `code` settings take priority | Read |

Tasks also get no `autoMode` entries from server-managed settings. A user who wants personal entries can draft them by running `/auto-mode-setup` in a local Code session.

**Where the block goes**

By default, Claude Code reads most keys from a single managed source, so a second source is either ignored or hides the first. On a device that already has a Claude Code managed-settings file, profile or `HKLM` registry policy, the `autoMode` block belongs in that existing source. A device with no other Claude Code managed settings can take this `managed-settings.json`:

```json
{
  "parentSettingsBehavior": "merge",
  "autoMode": {
    "environment": [
      "$defaults",
      "Key internal services: the ticket tracker at tickets.example.corp"
    ]
  }
}
```

The `parentSettingsBehavior` line stays in. If it is dropped, Claude Code disregards the managed policy values that Claude Desktop supplies to tasks and Code sessions, other than in a Code session that gets `code` settings from a Claude apps gateway.